Anyone able to open a pull request could obtain a Claude `org:admin` token if a GitHub Actions federation rule is written too broadly. The pattern `repo:my-org/my-repo:*` has this flaw, since `pull_request` runs match it, even ones started from forks. Naming a single protected branch, as in `repo:my-org/my-repo:ref:refs/heads/main`, limits the rule to one workload identity. The Workload Identity Federation field involved is `subject_prefix`, which matches exactly except when a trailing `*` is present.